Security posture attestation fields, as Anthropic stores them for claude.ai organizations, include these items:

* the security control that the attestation concerns
* the value, which is Completed, Accepted risk, or Failed
* when the attestation was made, plus its end date if it has one
* the account of the person who attested

One more item appears only in some cases: a copy of the current value of an automatic or information-only control, captured when the person attested. The written comment is stored as a separate part and is not among the fields.